Claude Tag handles group DMs and one-to-one DMs in Slack differently. In a group DM that includes Claude, it acts with its own service accounts and the work bills to the organization. In a one-to-one DM between `@Claude` and a user who has connected a Claude account, the session runs on that user's own claude.ai account, uses their personal connectors, and bills to their seat. Pull requests opened from a one-to-one DM are still authored by the Claude GitHub App.